**Why the first agent keeps talking**

After moving a travel-agency assistant from the OpenAI Agents SDK to the Claude Agent SDK for Python, Priya noticed that the front-desk agent spoke again once the flights specialist had finished. In her old app it went silent for good.

The two SDKs follow different models. In the OpenAI Agents SDK, `handoffs=[specialist]` exposes a `transfer_to_specialist` tool. When that tool is called, the specialist takes over the conversation and the first agent is done.

The Claude Agent SDK uses subagents, which are specialists defined with `AgentDefinition` and passed in `ClaudeAgentOptions(agents={...})`. The main agent, called the orchestrator, delegates to one through the `Agent` tool, receives the results and stays in control. Priya's front-desk agent is working as designed: the flights specialist reports back to it. If a permanent takeover is essential to her app, she can consider a thin Python dispatcher instead of LLM-decided routing.